How many times has the library's catalog assistant been revised since launch? A developer at a public library system is asked this before a staff meeting and is about to search old commit messages.

Claude Managed Agents can answer directly, since every update that changes an agent (the stored model, system prompt and tools) creates a new version. The Anthropic Go SDK lists all of them through an auto-paging iterator, `client.Beta.Agents.Versions.ListAutoPaging`, in the `Beta` namespace.

```go
count := 0
iter := client.Beta.Agents.Versions.ListAutoPaging(ctx, agent.ID, anthropic.BetaAgentVersionListParams{})
for iter.Next() {
    version := iter.Current()
    fmt.Println(version.Version)
    count++
}
if err := iter.Err(); err != nil {
    panic(err)
}
```

`iter.Next()` drives the loop, `iter.Current()` yields the version at hand, and `iter.Err()` is checked once the loop ends. The arguments are the context, the agent ID and an empty `anthropic.BetaAgentVersionListParams{}`.